**"The tests are running," then silence: is the program done?**

Not necessarily. With async tools on the Messages API, `claude-opus-5-6` can say that work is under way and end its turn without calling `wait`. Exiting there would leave the final result unsent. Anthropic's Python example instead records the reply, gives the running calls up to 30 minutes for one to finish, sends whatever late results arrive, and starts another pass. It quits in two situations only at this point: the half hour produced nothing, or no call was running. The constant behind the half hour is:

```python
MAX_IDLE_SECONDS = 1800
```